**Q: I'm new to administering Claude for my company. Somebody changed the feature that lets people search all our connected sources. Where would I see that?**

That feature is the "Ask your org" setting, which lets members search across the sources the organization has connected. Query Anthropic's Compliance API activity feed with `GET /v1/compliance/activities` and look for a `ClaudeOrganizationSettingsUpdated` activity. Its `updates` array lists the changed settings, and the entry you want has the type `ask_your_org_enabled`. The entry's `previous_value` and `current_value` are booleans describing the setting before and after the change, and either can be null or absent. A change from on to off looks like this:

```json
{
  "type": "ask_your_org_enabled",
  "previous_value": true,
  "current_value": false
}
```